`*beta_agent_toolset_20260401(env)` unpacks the built-in toolset into the list returned by the `tools` factory of a Python `EnvironmentWorker`, the SDK worker for self-hosted sandboxes in Claude Managed Agents (beta). A custom tool that you implemented goes in the same list after it. In this argument, `get_order_status` is an async function decorated with `@beta_async_tool`:

```python
tools=lambda env: [*beta_agent_toolset_20260401(env), get_order_status]
```

The worker answers only the tools registered with it, which is why both parts appear.